**Questions and answers: repositories and migrations at Spotify**

These answers draw on "Asynchronous coding and the end of the IDE with Spotify," the Office Hours Q&A in which Boris Cherny interviewed Niklas Gustavsson.

**Who is Niklas Gustavsson, and what did the interview cover?**
He is Chief Architect and VP of Engineering at Spotify. Cherny, Creator of Claude Code at Anthropic, spoke with him about life after the IDE (integrated development environment), throwing agents at 20 million lines of code, and why the fundamentals still apply.

**Does Spotify keep its code in one place?**
No. Gustavsson described two kinds of repository. A few monorepos are very large, and Spotify is gradually moving towards them. Thousands of small repositories, which he calls polyrepos, still exist alongside them.

**How does that split affect his own use of Claude Code?**
Most of his work takes place in the monorepos, where he usually has a few Claude sessions and terminals going. A visit to a polyrepo gets a more temporary Claude session.

**How did Spotify once handle a migration across all that code?**
It sent a migration description or tutorial to every team and asked each one to carry out the migration manually for all of its components.

**What was built to replace that process?**
Spotify built infrastructure named fleet management. According to Gustavsson, the aim was to find ways of applying mutations to the whole code base, living in thousands of repositories, in place of having each team do the work by hand. Cherny summed up the motivation in the interview: "Because every team was kind of doing the same thing."